To submit someone else's work to the Anthropic Terraform project, a contributor keeps it apart from any Contribution of their own and labels it conspicuously with the words "Submitted on behalf of a third-party: [named here]". Full details of where it came from must be given, along with any license or other restriction the contributor personally knows of; related patents, trademarks and license agreements are examples, not a complete list. These steps for submitting such work to Anthropic, PBC appear in section 7, Third-Party Work, of the Individual Contributor License Agreement v2.2.